# Sprint planning notes: can bucket setup be fully scripted?

**Context.** The platform team wants new Claude Platform workspaces to get customer-owned storage for Enterprise Frontier Safeguards (EFS), a beta offering, with as little clicking as possible. Customer-owned storage is a bucket in the team's own cloud account that holds EFS data in place of Anthropic-managed storage.

**Item 1: provider.** Someone assumed that Claude Platform meant Amazon S3 only. It accepts both Amazon S3 and Google Cloud Storage. The team already works in Google Cloud, so it picked Google Cloud Storage.

**Item 2: cloud-side work.** This comes first, whichever provider is used: the bucket, its key, and its roles are created before anything is connected. For Google Cloud Storage the full list has four entries:

1. The bucket.
2. An encryption key, which encrypts the bucket.
3. Custom roles.
4. Grants to Anthropic's accounts, which give Anthropic access to the bucket.

The first draft of the ticket stopped at custom roles. The grants were added as their own task.

**Item 3: connecting the bucket.** One path is to connect the finished resources in the Claude Console. The other is the Admin API, which can register, activate, and attach a bucket on Claude Platform.

**Item 4: the step that stays in the Console.** Choosing the Admin API does not remove the Claude Console from the process, because the setup file is still obtained there. The ticket title changed from "Console-free setup" to "Admin API setup, with setup file from the Claude Console".

**Actions.** One engineer owns the four Google Cloud items, a second fetches the setup file from the Claude Console, and a third writes the Admin API automation.